Wen runs many sessions on Claude Platform for a market research firm. He wants his team chat to show three moments: when a session changes, when the evaluation of its outcome ends, and when it hits its budget.

The Claude API's beta webhooks have an event type for each: `session.updated`, `session.outcome_evaluation_ended` and `session.budget_reached`. The `data` object of all three has the same fields besides `type`: `session_id`, `organization_id`, `workspace_id` and `id`. One Python branch can therefore handle them, with the payload parsed into a dict and `post_to_chat` as Wen's own function:

```python
WATCHED = {
    "session.updated",
    "session.outcome_evaluation_ended",
    "session.budget_reached",
}
data = event["data"]
if data["type"] in WATCHED:
    post_to_chat(data["type"], data["session_id"], event["created_at"])
```

The code uses `session_id`, the ID of the session that triggered the event, because `data.id` is deprecated. `created_at` is the RFC 3339 time when the event occurred.